Yesterday Claude could read Noor's event-planning spreadsheets, and today it can't reach anything in her Google Drive. She has a venue call in an hour and needs the guest counts.

The place to look is her list of connectors at claude.ai/customize/connectors/yours. If Claude has lost access to her Google account, the Google Drive connector's row shows **Reconnect**. Noor selects it and signs in to Google again.

If a reconnection error keeps coming back, she starts the connection over. On the Google Drive connector's page she selects **Disconnect**, which signs Claude out of Google. Then she connects again: she opens the Connectors directory at claude.ai/customize/connectors, selects **Google Drive**, chooses **Connect**, **Connect to Claude**, or **Add**, whichever the page shows, and signs in to her Google account, granting the requested permissions.